So that the `gh` CLI can attribute traffic to Claude Code, release 2.1.120 of Claude Code started passing a marker to its subprocesses through the environment. When Claude Code launches `gh` as a subprocess, `gh` has that marker available to it. The marker is an environment variable, and its name is `AI_AGENT`.